The ordering bot for a wholesale bakery got a new sentence about minimum quantities in its system instructions. On the next call, the product sheets and chat history were processed from scratch, yet the function definitions still came back as reused. The developer wonders whether something is broken.

Nothing is. With prompt caching in the Claude Messages API, each `cache_control` breakpoint marks the end of a cached segment, and invalidation only runs forward. Editing the content at one breakpoint invalidates that segment and every segment after it, and segments before it stay valid. The bakery's order was tools, instructions, product sheets, conversation, so the edit spared only the tools.

Edits made during a live conversation carry an extra risk: on models with preserved thinking, a request that alters earlier content can get a 400 error when it sends thinking blocks back. Send such changes in a new message.